`BOControllerError_NULL_POINTER`, code 0, is the first breakout room (BO) error code in the Zoom Windows Meeting SDK and means the BO controller is null because the SDK is not initialized. `BOControllerError_WRONG_CURRENT_STATUS` is code 1 and signals an incorrect current status. `BOControllerError_TOKEN_NOT_READY`, code 2, says that the token is not ready. `BOControllerError_NO_PRIVILEGE` carries code 3 and indicates that there is no privilege to perform the action.